**Set-point updates in a Claude Sonnet 5.5 system prompt**

Set-point updates are progress messages requested for specific moments in a turn, for instance one line on the planned action ahead of the first tool call and a short recap at the end. Claude Sonnet 5.5 follows system prompt instructions of this kind, and they are most useful in human-in-the-loop work. Before adding them, strip out any instruction that suppresses updates, such as "hold all findings for the final response."